**Q: What exactly is the "Image Generator" plugin from MegaScenes that I saw for Claude? Does it draw any picture I describe?**

Its stated purpose is narrower than the name suggests. Image Generator is a plugin in the Claude plugin marketplace, made by MegaScenes, and it is built for shape illustration. What it produces is a modular pattern tile, assembled from four explicit ingredients: the shapes, how they repeat, the layout and the colour palette. The finished tile is saved in your MegaScenes library. The listing describes pattern tiles only, so a request built from geometric shapes and repeats fits what MegaScenes says the plugin does.